Subtitles in several languages seemed like a natural fit for a dictionary keyed by language code, so a museum audio-guide developer wrote this Java class, and building the request failed with a validation error:

```java
static class Caption {
    public Map<String, String> translations;
}
```

The app uses structured outputs, in which the Claude Java SDK derives a JSON schema from the class passed to `outputConfig(Class<T>)`. A `Map`-typed field produces an empty `"properties"` field in that schema. Each class must define at least one property, so validation rejects it. The check is local and happens without a request being sent.

One way to restructure is to turn each key and value into named fields of a class and hold those in a list:

```java
static class Translation {
    public String language;
    public String text;
}

static class Caption {
    public List<Translation> translations;
}
```

Both classes now define properties, and your code can rebuild a map from the list afterward.